**We want Claude Code's commands sandboxed on every laptop, reaching only npm and GitHub, with no way around it when something gets blocked. What would that look like?**

Put a `sandbox` object in your managed settings, the administrator-deployed configuration such as `managed-settings.json`:

```json
{
  "sandbox": {
    "enabled": true,
    "allowUnsandboxedCommands": false,
    "network": {
      "allowedDomains": ["registry.npmjs.org", "github.com"],
      "allowManagedDomainsOnly": true
    }
  }
}
```

`"enabled": true` turns the sandbox on. With `allowUnsandboxedCommands` set to `false`, a blocked command never gets to retry outside the sandbox. The `allowedDomains` list confines network access to the npm registry and GitHub, and `allowManagedDomainsOnly` prevents users from adding domains of their own. To also refuse startup when the sandbox fails its startup check, add `"failIfUnavailable": true`, which doesn't do so in an Anthropic-hosted environment.